Tone, cost and quality of output were the three grounds on which the writing platform Lex picked its primary AI model, as Anthropic's case study recounts. The selection followed a period in which Lex tried out a variety of large language models, and the one it settled on for assisting its writers was Claude.